Every morning, open-source maintainer Aiko types nearly the same request into Claude Code, and only the ticket number changes. She would like to save the wording once and supply just the number each time.

A slash command, which is a Markdown file containing a prompt, can do this with the `$ARGUMENTS` placeholder. According to the command-development skill in Anthropic's plugin-dev plugin, `$ARGUMENTS` captures all of the arguments as a single string. The skill's example file reads:

```markdown
---
description: Fix issue by number
argument-hint: [issue-number]
---

Fix issue #$ARGUMENTS following our coding standards and best practices.
```

Typing `/fix-issue 123` expands the prompt to "Fix issue #123 following our coding standards...", and `/fix-issue 456` gives the same sentence with 456. Aiko has only one value to pass, so a single captured string is all her command needs.